Forty lookups into reconciling a seed catalog against growers' lists, an agent on Claude Opus 5.6 shows fresh reasoning in its trace. The developer had assumed one burst of reasoning per job and had treated `max_tokens` as a cap on the entire run.

Reasoning that shows up partway through a tool loop is interleaved thinking, meaning thinking between tool calls. It is part of adaptive thinking and on by default in the Messages API, so it belongs in any cost estimate or output limit for a task with many calls.

Two details shape the estimate. Each round of thinking is billed as output, and then as input for the rest of the turn. `max_tokens` applies to each request, so it does not bound the whole loop. For the whole turn, a task budget gives the model a target to work toward.